**Decision guide: Claude API or Claude Console?**

Developers who build on Anthropic's Claude work with two related tools. The Claude API is what an application is built with: code calls it to use Claude. The Claude Console is where the developer manages three things that go with that work, namely API keys, usage, and billing.

To pick the right tool, look at what the task is about.

- **The task is building something that uses Claude.** Use the Claude API.
- **The task concerns an API key,** the credential that goes with API access. Go to the Claude Console, where keys are managed.
- **The task concerns usage,** meaning how much the Claude API is being used. Usage management also belongs to the Console.
- **The task concerns paying for the Claude API.** Billing is the third area that the Console covers.

Written guidance on both tools sits together in the Claude Help Center, in a collection titled Claude API and Console. It is divided into six groups: Using the Claude API and Console, Claude API Usage and Best Practices, Pricing and Billing, Troubleshooting, API FAQ, and API Prompt Design. A developer with a payment question can read Pricing and Billing and then manage billing in the Console, while someone refining a prompt can start with API Prompt Design.